**Security benefits listed in SEP-2207**

SEP-2207, the Model Context Protocol (MCP) proposal on refresh tokens created 2026-02-04, names two positive security implications. The first is reduced token leakage risk: not issuing refresh tokens to clients that don't advertise support lowers the chance of long-lived tokens being stored insecurely. The second is defense in depth: a risk-based assessment step gives Authorization Servers the flexibility to implement additional security controls.